Mei is designing the data model for a customer-support agent. Some of its workflow instructions sit in local folders, others come from remote servers, and she wants to know which fields one record needs to cover both.

The illustrative host sketch in SEP-2640, the Model Context Protocol (MCP) Skills Extension (created 2026-04-23, status Final), answers this with a single skill registry. A skill is a directory with a `SKILL.md` file of instructions, and each registry entry records three things about it:

- `name`, taken from the entry's `frontmatter`
- `description`, also from the `frontmatter`
- the origin

The origin has two forms. For a filesystem skill it is the local directory. For an MCP skill it is the server identity plus the resource URI of the `SKILL.md`, such as `skill://refunds/SKILL.md`. The sketch is a recommendation, so Mei can adapt the layout to her architecture.